A hobbyist programmer who contributes to community projects on weekends was curious about two things. She wanted to know whether Anthropic's software contains freely licensed components, and, if so, how those components' licenses relate to the agreement she accepted as a consumer user of Claude.

Both topics were covered in the Consumer Terms of Service update that took effect on April 15, 2024. Anthropic clarified that its software may include open source software. It also described how open source license terms interact with the Consumer Terms of Service. The Claude Help Center article "Terms of Service Updates" listed this as its "Open Source" change, but it only reported that the description exists and did not spell out how the interaction works. To learn the actual rule, she needs to read the Consumer Terms of Service in full, as Anthropic encouraged users to do.